**ClaudeBot, Claude-User and Claude-SearchBot**

ClaudeBot, Claude-User and Claude-SearchBot are the three web robots that Anthropic uses to access web content. ClaudeBot gathers public web data for model development, Claude-User retrieves web content at a user's direction, and Claude-SearchBot supports searching the web. Anthropic keeps the robots separate to give website owners transparency and choice. An owner can set site preferences to enable the bots that should reach the site's content and limit the ones that should not.